**Where a refusal shows up, and what isn't a stop signal**

To tell a user that a turn was cut short, by a refusal for instance, a Claude Managed Agents client looks at the idle event. Text from the agent doesn't signal completion when async tools are on, and an error event doesn't either, since the agent's tool-calling scripts may remain open afterward. The Python reference client displays `agent.message` text and `session.error` messages as they arrive and continues. The kind of early stop is read from `stop_details.type` on `session.status_idle`.

```python
if event.type == "session.status_idle":
    if event.stop_details:
        print(f"Stopped early: {event.stop_details.type}")
```